The cohort summary is a file named `_summary.md` that the `/semester-handoff` skill writes as its third workflow step. The skill belongs to the legal-clinic plugin for law school clinics in Anthropic's claude-for-legal repository. It produces the summary only after every per-case handoff memo has been written, and saves it at this path:

```
~/.claude/plugins/config/claude-for-legal/legal-clinic/handoffs/[semester]/_summary.md
```

The `[semester]` placeholder stands for the semester that is ending.